**Who actually shows the message when Claude Fable 5 calls `send_to_user`?**

*I assumed the Claude API pushes it to my users somehow, but nothing appears in my app.*

Your application does the showing. `send_to_user` is a client-side tool, meaning one you define and handle yourself. When Claude Fable 5 calls it, read the message from the tool's input, render it directly in your interface, and send back a simple acknowledgement as the tool result. The agent then carries on, because the call doesn't end its turn.

The pattern is dependable for long-running, asynchronous agents because tool inputs are never summarized: the text the model puts in the input reaches your code intact. Add a system prompt instruction to use the tool as well, since Claude Fable 5 rarely calls it otherwise.